Patent mode in the `/claim-chart` skill of Anthropic's claude-for-legal repository has three sub-modes. `--infringement` maps claim elements against an accused product, for PLR (Patent Local Rule) 3-1 infringement contentions, IPR/PGR response exhibits and complaint exhibits. `--invalidity` maps claim elements against prior art, for PLR 3-3 invalidity contentions, IPR/PGR petition exhibits and §102/§103 defenses. `--review` audits a chart that someone else produced. IPR and PGR stand for inter partes review and post-grant review.